**Q: Did Dust notice any measurable change in how Claude does research as the models got better?**

It did. Dust, the AI agent platform, reported in Anthropic's case study that the number of sources Claude consulted for a single research task grew from five to fourteen as Claude's agentic capabilities improved. Autonomous research was where Claude's difference showed up most clearly. Dust co-founder and CTO Stanislas Polu described the behavior of what he called "the new Claude models," without naming versions: "The new Claude models didn't just answer the question; it proactively explored adjacent information and synthesized across sources." He added that this behavior is exactly what enterprise agents need.